**Q: Prerequisites checklist for registering a Sign in with Claude OAuth app? Short version, please.**

Signing in with Claude is in beta, and creating its OAuth app takes the following:

* **An organization in the Claude Console.** A claude.ai organization doesn't work. The Console organization must be on the first-party Claude API, `api.anthropic.com`.
* **The Admin role** in that same organization.
* **A way to authenticate as the app, if the app has a back end** (a server that you run). You have two options: a client secret that you create in the Console, or a signed JWT issued by an identity provider such as AWS, Google Cloud, or Kubernetes.

A desktop, mobile, or CLI app with no back end needs only the first two items, since it sends no credential.